Before a two-day hackathon, a student team plans a tool that turns lecture notes into Word handouts. Their lead wants a short setup checklist so that nobody loses the first morning.

Anthropic's `docx` Agent Skill suits the project. Agent Skills are folders of instructions, scripts, and resources that extend Claude, and using them through the API has two prerequisites.

The first is credentials, either for the Claude API or for a cloud platform that offers Skills. Those platforms are Claude Platform on AWS, Claude Models on Google Cloud (Anthropic managed), and Microsoft Foundry, where only Hosted on Anthropic deployments qualify.

The second is the code execution tool in the request's `tools` array:

```python
tools=[{"type": "code_execution_20250825", "name": "code_execution"}]
```

Because Skills depend on that tool, the team should choose a model listed in its API support section.